Five retries later, a news-summary app's bucket is still refused under **Safety Case and Transcript storage**. Its engineer considers redeploying the latest setup file over the old one.

She shouldn't. The bucket is Amazon S3 customer-owned storage for Enterprise Frontier Safeguards (beta), and its IAM roles have fixed names such as `anthropic-efs-ingest`. Such a bucket can't receive Transcripts and Safety Cases, so retrying achieves nothing, and the setup file must not be used to update its setup.

The way forward is to change to a new bucket. In the Claude Console, select it under both **Sealed Safety Data storage** and **Safety Case and Transcript storage**, and only then save. If the dialog supplies a file with fixed role names, don't run it, and contact your Anthropic account team. On Claude Platform on AWS, ask that team before doing anything else.